**The materiality threshold as the setting to tune**

The materiality threshold in the regulatory-legal plugin of Anthropic's claude-for-legal repository is the filter that decides whether a regulatory development shows up immediately, in the weekly digest, or not at all. The plugin's cold-start-interview skill singles it out as the piece of setup that needs adjusting, and gives Claude this line to say: "The threshold is the part to tune — too tight and you miss things, too loose and you stop reading the digests."